**Q: I set `desktopMcpServersListScope` to `"off"`, yet Claude Desktop seems to be enforcing our MCP allowlist in more places than before. What could cause that?**

Claude Desktop can read `"off"` as `"all"` when the key is in the wrong place. The value `"off"` (denylist only, in local Code tab sessions) belongs in server-managed settings or in an MDM or OS-level policy. A managed settings file is suitable only on a device that has no MDM or OS-level policy and no Claude Code value in the HKCU registry. Setting it anywhere else can trigger the switch to `"all"`, and so can setting `managedSourcesBehavior` to `"merge"` in any managed source. The key requires Claude Desktop v6.28899.2 or later.